# Worked example: returning to stopped Claude Code sessions over SSH

Priya works on a remote machine over SSH. Her shell sets a gateway `ANTHROPIC_BASE_URL`, and her sessions authenticate with a gateway `ANTHROPIC_AUTH_TOKEN`. She runs Claude Code v2.1.217 and opens agent view, the research-preview list of background sessions, from her project directory:

```bash
claude agents
```

**The badge.** One row carries a pull request badge drawn as a hyperlink. Claude Code can't detect hyperlink support in her SSH terminal, but v2.1.217 started rendering the link regardless; earlier releases fell back to plain text. Setting `FORCE_HYPERLINK=0` would give her plain text.

**The gateway.** She attaches to a stopped session from the directory it runs in. v2.1.211 restored forwarding of the shell's gateway `ANTHROPIC_BASE_URL` when a session is woken by attaching or replying from that directory, under the same conditions as a fresh dispatch. The session resumes on the gateway instead of reporting `Not logged in`.

**The conversation.** One folder in the transcript store is unreadable. The saved conversation still loads, because v2.1.214 made reopening a stopped session tolerate that.

**The agent.** She had started this session with `--agent` and then backgrounded it. v2.1.216 began restoring the agent's system prompt and tool restrictions on resume or restart, searching the session's own directory first when the workspace is trusted, as hers is. Had the agent been deleted, the session would have opened with a warning and continued with the default tools and system prompt.

**An older session.** Back in agent view she types a bare `/resume`. The picker, added in v2.1.212, lists past sessions of the repository she opened agent view from.